The office manager of a small architecture firm is choosing a lodging tool for colleagues who visit building sites. Before adding anything to Claude, he wants to know two things: where such a tool is filed, and whether anyone has confirmed who its developer is.

The Claude marketplace listing for iQuota Hotels, a plugin made by iQuota for finding and booking independent hotels, apartments and villas, answers both. It appears under two categories, Travel and Trips. Its developer tier, a label shown on the listing, is Verified. The marketplace explains the label in one sentence: "Verified plugins come from developers whose identity Anthropic has verified." That statement concerns the identity of the developer, so the manager can read the Verified tier on iQuota Hotels as meaning that Anthropic has verified the identity of the developer behind the plugin.